Oleg runs operations for a two-person analytics startup. His MCP server's OAuth provider issued a new long-lived secret for renewing access, and he needs the stored copy updated without rebuilding the credential.

In the Anthropic Terraform provider's `anthropic_beta_vault_credential` resource, that secret goes in `auth.mcp_oauth.refresh.refresh_token_wo`. It is the sensitive, write-only OAuth refresh token that the API uses to get a new access token when the current one expires. Terraform never stores it, so editing the token alone gives Terraform nothing to detect. The new value is sent to the API in place only when Oleg also changes the number in `refresh_token_wo_version`. His version was `1`, so inside the `refresh` block he updates both lines as shown. Setting a write-only argument needs Terraform 1.11 or later.

```terraform
refresh_token_wo         = "new_example_refresh_token"
refresh_token_wo_version = 2
```